**A spend limit increase request in my Claude API results shows `"resolution": {"type": "decision"}`. That means our own approve call handled it, correct?**

It might have, but the value does not prove it. The `resolution` field of a `spend_limit_increase_request` object records how the request was resolved, and type `decision` covers every route other than automatic approval. Those routes are an approve or deny call to the API, an admin's action in claude.ai, or an action by Anthropic. A denial is therefore also a `decision`, so read `status` to see whether the outcome was `"approved"` or `"denied"`. While the request is still pending, `resolution` is `null`. Requests approved automatically use the other type, `auto_approval`.